**Q: Several hundred chunks to embed. How does Anthropic's RAG cookbook example handle that many?**

It loops over batches. The Python class `SummaryIndexedVectorDB`, an in-memory vector database in the Claude Cookbook retrieval augmented generation (RAG) guide published July 2, 2024, sends texts to Voyage AI's `voyage-2` embedding model 128 at a time, so more than 128 documents can be embedded. Here `self.client` is a `voyageai.Client` and `texts` holds one string per chunk.

```python
batch_size = 128
result = [
    self.client.embed(texts[i : i + batch_size], model="voyage-2").embeddings
    for i in range(0, len(texts), batch_size)
]
self.embeddings = [embedding for batch in result for embedding in batch]
```

The loop yields a list of batches, and the last line flattens those batches into a single list of embeddings.